**Fixing too few advisor calls in a coding agent**

Coding is a domain where an unsteered executor, the Claude model carrying out the task, tends to consult its advisor model less than it should. To reach roughly two to three well-timed calls per task with the advisor tool (beta header `advisor-tool-2026-03-01`), order the system prompt deliberately: the timing block goes first, the advice-handling block comes immediately after, and other mentions of the advisor follow later. Both blocks make up Anthropic's suggested system prompt for coding tasks. A Haiku executor such as Claude Haiku 4.5 on mostly coding work uses a separate replacement block.